**How many days does `draining` last before it times out?**

It has no timeout. Under Enterprise Frontier Safeguards (EFS, in beta), a customer-owned bucket's status in the Claude Admin API turns to `draining` once the last workspace has been detached from it, and the status never moves on by itself.

Exactly two actions end it. You can attach the bucket to a workspace again, or you can delete the bucket's External Storage, which is Anthropic's record of the bucket. If you're retiring the bucket, the delete is the route to take, and you keep both the bucket and Anthropic's access to it until that delete finishes.